**What a user said, and who sent it, in an Amazon Bedrock session**

To learn what a user wrote to a Managed Agents session on Amazon Bedrock and which caller submitted it, read the events of type `user.message` from the beta List Events endpoint. The message body is in the `content` array, made of text, image, document or redacted blocks. The caller's identity is in `sent_by`, where a null value means the sender was not recorded. Every such event carries a unique `id` with the prefix `sevt_`.